In the Claude for Financial Advisors Individual Contributor License Agreement v2.2, Section 7 (Third-Party Work) prescribes a label for submitted work that is not the contributor's original creation. When sending such work to Anthropic, PBC, the contributor must conspicuously mark it as "Submitted on behalf of a third-party: [named here]". The marking accompanies two other conditions: submitting the work separately from the contributor's own original Contributions, and identifying its source and any license or other restriction the contributor is personally aware of.